Signing in with `ant auth login --profile admin --scope org:admin` makes `admin` the active profile. That matters when you run Terraform at a terminal on a Claude API configuration holding both organization and Managed Agents resources: the Anthropic provider's unaliased block follows the active profile, and it serves every resource that names no `provider`. Point that block at a workspace login by running `ant profile activate default`. If you have never created a `default` profile, run `ant auth login --profile default` instead.